**Which tools does Alma expose to Claude? Exact names, please.**

The Claude marketplace listing for Alma, an AI nutrition coach, provides five tools:

```
get_user_profile
get_meal_data
get_alma_score_data
get_goals
get_weight_history
```

All five names begin with `get_`, and they refer to the user profile, meal data, Alma Score data, goals, and weight history. The listing describes the purpose of connecting Alma to Claude as bringing a user's nutrition context into Claude conversations, including meals logged, nutrient gaps, Alma Score trends, and coaching history.